`/scim2/Users` is the Zoom SCIM2 API path for listing and creating users. The Zoom Plugin for Claude, found in Anthropic's knowledge-work-plugins repository, records two operations on it in its SCIM2 reference: GET lists users and POST creates a user. Their operation IDs, the identifiers given to each operation, capitalize the SCIM2 part differently:

```
GET   /scim2/Users   List users      userSCIM2List
POST  /scim2/Users   Create a user   userScim2Create
```